**Q: I'm new to PagerDuty events. In the body for `/v2/enqueue`, what goes in `routing_key`, and how do I say what I want to happen to the alert?**

The `routing_key` is the integration key, a string of 32 hexadecimal characters, and it is also what authenticates the request. What happens to the alert is set by `event_action`, which accepts one of three values: `trigger`, `acknowledge` or `resolve`. The PagerDuty Events API v2 reference in the claude-tag-plugins `pagerduty-api` skill writes these two fields as follows, with the vertical bars marking alternatives:

```
"routing_key": "<32-hex-char integration key>",
"event_action": "trigger" | "acknowledge" | "resolve"
```

A real request carries exactly one of the three actions, for example `"event_action": "trigger"`.